Devon's company routes Claude Code through a Claude apps gateway, and his manager wants the data team's spend shown separately. He tried naming a claude.ai Project, but usage reports can't show Claude apps gateway usage by Project. The alternative on a gateway is a billing group.

This works only if the administrator has set `admin.billing_group_tag`. In that case Devon sets the Claude Code key `attributionProject` to one of his own identity provider (IdP) groups, and his spend is logged under that billing group. If he belongs to a group called `data-engineering`, he adds this to `~/.claude/settings.json`:

```json
{
  "attributionProject": "data-engineering"
}
```

Version v2.1.327 or later is required in two places: on the gateway and on Devon's machine. An update on only one side isn't enough, so he should confirm the gateway's version with the administrator.